**Q: We maintain our own copy of the prefixes that rate-limit messages start with so we can categorize them. Is there an official list in the Claude Agent SDK for TypeScript?**

There is, with a caveat about its status. Version 0.3.211 of the TypeScript SDK added rate-limit message prefix buckets, `USAGE_LIMIT_ERROR_PREFIXES` and its sibling exports, for classifying rate-limit messages without hand-mirrored lists like yours. The caveat is that they were added as `@alpha` exports, so take that marking into account before building on them. On 0.3.211 or later, you can use these exports in place of the copy that your team has been maintaining.